Technology / Product Complement is a bucket within Strategic Fit Analysis in S&P Global's Corporate Development tear sheet, a profile of a potential acquisition target defined by the tear-sheet skill in anthropics/financial-services. It covers three questions: whether the target fills a gap in the acquirer's portfolio, what the target's tech stack looks like, and who its technology vendors are. If the target already uses the acquirer's technology, Claude is instructed to explain why that is a strong integration signal.